**Grades of Evidence in Claude API Cost Optimization**

A savings claim about Claude API spend can rest on very different foundations, and the `/claude-api cost-optimize` workflow makes the foundation visible at two points in its report. The workflow calls each individual way of cutting cost per completed task a *lever*. Prompt caching, the Batch API and lower `effort` are examples.

The first point comes before anything changes. Candidate levers appear in a ranked shortlist with the columns `Lever | Type (free win / tradeoff) | Savings ceiling | Data source (measured / usage logs / code estimate)`. A free win lowers cost without lowering output quality, and a tradeoff exchanges cost for intelligence. The data source column tells the reader where a ceiling came from, and the ceiling may be expressed only in the unit tier that this data supports.

The second point is the set of changes. Every lever is written as a separate diff, because an effect can be traced to its cause only when the levers are kept apart. A tag on each diff states how far it got: *applied and measured*, *proposed*, or *needs an eval*.

The strongest grade, *applied and measured*, is available only where the user approved the measurement runs. Such an entry sets expected cost per task beside measured cost per task and says whether the pass rate held.

The two weaker grades cover levers whose runs the user did not approve and tradeoff levers that have no eval yet. These remain proposals. A proposal is still quantified, since it carries the savings expected from the lever and the quality cost that has been published for it.